The outbox mock of Anthropic's launch-your-agent Claude Code skill, in which an agent writes would-be actions to files in place of calling an unwired connector, is set up with two additions. One is a single line in the system prompt:

```
You cannot send/post X directly yet. For each action you would take, write the exact payload to the outbox instead.
```

The other is a rubric criterion checking that every outbox payload is complete and matches the schema.